**Does Claude Desktop verify that our org's policy actually takes effect on a remote machine over SSH? What makes it fail?**

Claude Desktop 3.6556.1 or later runs a policy check in SSH remote sessions: it asks Claude Code on the host which permission rules are in force there. Two situations fail the check. In the first, Claude Code lists none of the deny and ask rules sent with your policy as managed policy. In the second, Claude Code reports that it left out your policy, and the managed settings that it applies instead lack a limit from your policy. Either one is enough. The result is Claude Code's own report, and a failed check doesn't block the session.